Sometimes work on a Zoom integration is stuck on authentication, and sometimes the auth decisions will determine how the whole integration is built. The Zoom plugin in Anthropic's knowledge-work-plugins repository assigns both cases to one skill. That skill covers selecting the app type, selecting the OAuth grant, planning scopes, exchanging and refreshing tokens, and debugging auth along with assumptions about the environment. Its name is `/setup-zoom-oauth`.